Two RBAC Groups in a Claude Enterprise tenant can end up with identical names, because the Claude API does not block a repeat. The reason lies in how the `name` body parameter of the beta endpoint `POST /v1/organizations/rbac_groups` is defined: it is a string of 1 to 255 characters with no uniqueness enforcement. Only Claude Enterprise organizations have access to this endpoint, which is called Create RBAC Group.